A paralegal at a logistics firm has been asked to track one more data point across a batch of customer contracts in Ivo. Some other fields have blanks too. Her worry is that an automated pass might overwrite answers already there or alter the agreements themselves.

The Ivo plugin for Claude handles both tasks through Ivo Assistant, the assistant in Ivo that replies to the plugin's queries. It can create AI-field definitions, and it can extract missing field values in rooms that she can access. She would have Claude create a definition for the new data point and then extract the values that are missing. The limits address her concern: existing answers are skipped, contracts are not edited or deleted, and existing field definitions are not edited or deleted either. Using the plugin takes a paid Ivo account with Intelligence access and permission to the relevant contract rooms.